**Describing, versioning and categorizing a Claude Code plugin**

To help a Claude Code plugin be discovered and categorized, its manifest can list `keywords`. To mark its release, the manifest carries a `version` in semantic versioning form, MAJOR.MINOR.PATCH. A brief explanation of purpose goes in `description`, and the person behind the plugin goes in an `author` object holding `name`, `email` and `url`. The fields `homepage`, `repository` and `license` complete the set. None of these is required; the `plugin-structure` skill in the plugin-dev plugin calls them recommended metadata for `.claude-plugin/plugin.json`.

```json
{
  "name": "plugin-name",
  "version": "1.0.0",
  "license": "MIT",
  "keywords": ["testing", "automation", "ci-cd"]
}
```